**Cleared turn-scoped system messages are still part of the history**

A turn-scoped system message (beta, `clear_at: "next_user_message"`) stops being read by Claude once the next user message arrives, but it keeps its place in the `messages` array sent to the Claude API. On models with preserved thinking, removing it or changing its wording invalidates the thinking that follows, and the request can fail the prefix check with a 400 error. Only one situation justifies deleting it: the reminder holds content that must be removed, for example a secret or personal data.